**Absolute paths and double backslashes for MCP servers in Claude for Desktop**

A relative location such as the project's `target` folder is not enough when pointing Claude for Desktop at the Spring AI Java weather server, a Model Context Protocol (MCP) example. The full, absolute location of the JAR is required. On macOS and Linux it has the form `/ABSOLUTE/PATH/TO/PARENT/FOLDER/mcp-weather-stdio-server-0.0.1-SNAPSHOT.jar`. Windows users write two backslashes between folders in the JSON string:

```json
"C:\\ABSOLUTE\\PATH\\TO\\PARENT\\FOLDER\\mcp-weather-stdio-server-0.0.1-SNAPSHOT.jar"
```

This string is the last item of the server's `args` array in `claude_desktop_config.json`.